**After tool results get cleared on the Claude API, is there any record left in the prompt of which tools Claude called? I'm worried it loses the thread.**

With default settings, the calls are still there. Tool result clearing (`clear_tool_uses_20250919`) takes out only the results, and Claude's original tool calls, parameters included, stay visible in the context. The setting behind this is `clear_tool_inputs`, which defaults to `false`. It controls whether the parameters of a tool call are cleared together with the result. Leave it alone if you want those parameters preserved, or switch it on to remove them too:

```json
{
  "type": "clear_tool_uses_20250919",
  "clear_tool_inputs": true
}
```

This strategy belongs to context editing, a beta feature enabled through the `context-management-2025-06-27` header.